A civil engineer named Tomás drafts work reports in his firm's Claude Enterprise workspace and plans hiking trips in the Claude account he created himself. Both use one email address. He has been logging out and back in to get from one to the other, and he's never quite sure which one he's typing in.

Logging out isn't needed. Claude has an account switcher for a personal account and a Team or Enterprise organization account that share an email address:

1. Click your initials or name in the lower left corner of the screen.
2. Look for the blue checkmark, which marks the account currently in use.
3. Click the other account to switch to it.

After switching, Tomás sees that account's own chats and projects, since the two accounts keep them separate.